**Organization API and Admin API in Ruby SDK 1.75.0 and 1.76.0**

The Organization API endpoints became generally available in version 1.75.0 of the Anthropic Ruby SDK, released on 2026-09-30. In that version the Admin API gained Claude Enterprise analytics, spend limits, and RBAC (role-based access control) groups and roles. It also gained per-user usage and cost reports in its analytics, along with Plugins and Plugin Marketplaces. Removing a plugin's org-wide installation setting became possible too. Version 1.76.0, dated the same day, added the list spend limits endpoint.